**Q: Before handing a conversation from one Claude model to another, should I write a filter that removes thinking blocks the new model might not understand? I don't want to pay for junk.**

No filter is needed. Send the thinking blocks, which carry Claude's earlier thinking, exactly as you received them. That holds whether you are switching to another model or to another platform.

The API does the sorting: it drops any block that the model can't read, and it doesn't bill you for a dropped block. The rule to follow is to leave the blocks unchanged. Keep in mind that a dropped block's reasoning isn't available to the new model, so whether the reasoning carries over depends on which switch you make.